**Question:** Planning a first SPIRE rollout with Claude API access as the goal. Server plus agents, and that's every component, correct?

**Answer:** For `discovery`-mode federation, add one more: the SPIRE OIDC Discovery Provider. A default SPIRE install doesn't include it. Deploy SPIRE Server and Agent first, then run the provider as a separate service alongside SPIRE Server.

In `discovery` mode, Anthropic's Workload Identity Federation reads your OIDC discovery document from a public HTTPS URL, and the provider is what serves that document and the trust domain's JWT signing keys. Federation in this mode depends on the provider being both deployed and publicly reachable over HTTPS, so an internal-only endpoint won't do. If you register the JSON Web Key Set (JWKS) directly in `inline` mode, you export the JWKS instead.